**Declaring that the new session resource is a file**

Supplying the ID of an uploaded file is not enough when attaching it to a Managed Agents session on the Claude API. The request body must also declare the resource kind, using the exact string `"file"`. In the beta Add Session Resource endpoint (`POST /v1/sessions/{session_id}/resources`), that string belongs in the required parameter called `type`, written in JSON as `"type": "file"` beside `file_id`.